A finished company data analysis skill from Anthropic's data plugin should contain no leftover `[PLACEHOLDER]` text and no sections the company does not need; a company without dashboards, for instance, gets no dashboards section. It should also be easy to scan, which means liberal use of tables and code blocks. Claude receives these instructions from the Customization Notes in the data-context-extractor skill's template, in the anthropics/knowledge-work-plugins repository.